An event-ticketing company's support assistant is being audited by its own platform team, which asks one question per service: how does this caller pick its workspace? The answers so far are guesses.

On Claude Platform, a Messages API request travels through the workspace its credential acts on, and the way to choose that workspace depends on the credential type. For a company offering Enterprise Frontier Safeguards (EFS), a wrong choice can let a request succeed without EFS.

| Credential | How the workspace is set |
| --- | --- |
| Federation token, rule covering more than one workspace | `workspace_id` in the federation token exchange |
| Credential for more than one workspace | `anthropic-workspace-id` header |
| Developer API key for one workspace | The key's scope |

The refund service uses a single-workspace Developer API key, so its scope settles the matter. The seat-map service holds a multi-workspace credential and must send the `anthropic-workspace-id` header.